**Q: People keep generating long-term Amazon Bedrock API keys in the console, and each one shows up with a fresh IAM user. Is there a place to attach the block so I'm not chasing users?**

Yes, if the account is a member account in AWS Organizations. Attach the policy there as a service control policy (SCP). It then blocks the long-term bearer tokens of every IAM user in that account, including users created later, such as the ones the Amazon Bedrock console makes for each new long-term token.

The policy holds one Deny statement per endpoint: `bedrock-mantle:CallWithBearerToken` for `bedrock-mantle` and `bedrock:CallWithBearerToken` for `bedrock-runtime`, each conditioned on that endpoint's `bearerTokenType` key equaling `LONG_TERM`. It stops the tokens from being used, but not from being generated.